Moving a Claude workload from a third-party cloud provider to Anthropic's first-party inference service, or the reverse, will not guarantee matching responses to matching requests. Separate API calls with identical inputs might return different outputs on both. The same holds when temperature (the parameter controlling randomness in predictions) is set to 0. This behavior is known as non-determinism in APIs.